A newly hired operations manager at a bike-share company needs the web interface for the organization behind its rider-help assistant. She is logged in to AWS and has found the Claude Platform on AWS service page, but signing in from there fails. A teammate added a permission tied to the assistant's workspace ARN, with no result.

She needs `AssumeConsole`, the IAM action that lets a principal open the Claude Console for its Claude Platform on AWS organization through the AWS Console federation flow. It maps to no API route and does not bind to a workspace ARN, so the statement requires `Resource: "*"`:

```json
{
  "Effect": "Allow",
  "Action": "aws-external-anthropic:AssumeConsole",
  "Resource": "*"
}
```

A Claude Console session covers the whole organization. The team should grant this action only if she may see and act on all of it.